`Couldn't copy Claude Code to <host>` and `Couldn't install Claude Code on <host>` are Claude Desktop cards for SSH remote sessions whose setup fails after SSH has connected. At that stage the app couldn't place or start the remote server or the engine on the host, and these two titles cover causes that have no card of their own. To identify the cause, select **View details** and match the code in square brackets, such as `[ENOSPC]`, or the start of the message.